A home-renovation estimator stores each conversation whole, including the reasoning that Claude returns, so homeowners can resume later. The company is about to be sold, and the buyer will run the service from its own account. The developer asks which saved reasoning stays usable.

The answer depends on the model that produced it. Claude returns its reasoning in thinking blocks. With Claude Sonnet 5.5 (`claude-sonnet-5-5`), launched September 28, 2026, these blocks were tied to the model and the conversation. They also worked only in the account that produced them, or in an account linked to it. From any other account, the API dropped such a block before the model saw it, and the request succeeded.

The account restriction did not affect blocks from earlier models, such as Claude Sonnet 5. Sorting the archive by model shows which conversations depend on the buyer's account being linked.